Adding, updating and removing peering phone numbers through Zoom Phone's Provider Exchange API are three operations with three different OAuth scopes. The action word changes from `write` to `update` to `delete`, and only the `:admin` and `:master` forms exist in the listing. The Zoom plugin for Claude records the full set in its `granular-scopes.md` reference:

```
phone:write:peering_number:admin
phone:write:peering_number:master
phone:update:peering_number:admin
phone:update:peering_number:master
phone:delete:peering_number:admin
phone:delete:peering_number:master
```